A team that wants to express an agent's spend ceiling in euros or pounds cannot currently do so in a Managed Agents deployment, because US dollars are the one supported option. A code being valid under ISO-4217 is not enough: the beta Claude API accepts a closed set that expands only after a further currency has been priced. The code is written in capital letters, `USD`. It goes in the `currency` field next to `amount` (in cents) within `budget.max_list_cost` when calling `POST /v1/deployments`.

```json
"max_list_cost": {"amount": "2500", "currency": "USD"}
```